**What Claude Code does when asked to write tests**

Claude Code, Anthropic's coding agent, follows a set sequence when asked to write tests for existing code. It reads the source file and the reference test directory, meaning the folder of existing tests that the developer named as a style guide. It then generates a new test file in that existing style and runs it to confirm that the tests pass. If obvious coverage gaps remain afterward, Claude Code flags them and asks whether it should address them.